**Q: One of our designers is leaving Friday. She used her Claude account to sign in to a few other tools. Once I remove her from our Claude organization, that cuts off those tools too, right?**

It doesn't. Removing a user from a Claude Team or Enterprise organization leaves the apps she signed in to with Claude linked, and it doesn't close her accounts with those apps. With signing in to other apps with Claude, which is in beta, the link belongs to the user rather than to your organization. Remove her from each app individually as part of off-boarding. Keep in mind that owners don't see a list of the apps a user signed in to, so Claude won't show you which tools to cover.